**Image requirement: a writable `/mnt/memory`**

`/mnt/memory` has to be writable in any per-session sandbox image that serves memory stores for self-hosted Claude Managed Agents (beta), since the SDK worker creates each store's directory beneath it. The memory directories need no bind mount to the host. The worker uploads changes before the sandbox exits, provided that it isn't killed, and throwing the sandbox away leaves nothing behind to clean up.